**What counts as "sensitive" when Claude decides to hold back a result from my connectors in Slack?**

When you choose **Allow** for a Claude Tag task that uses your personal connectors (those on your own claude.ai account), Claude screens each result before posting and holds flagged ones for your review. Examples of what it looks for:

* Credentials and secret keys
* Personal identifiers
* Compensation, HR, and performance records
* Personnel changes: layoffs, offboarding, hiring, candidates
* Customer, deal, and other commercial information
* Privileged legal material
* Company strategy, unannounced plans, and in-flight projects
* Protected-class information
* Medical and health information
* Security incidents

Treat it as a screen; it doesn't guarantee catching everything. Picking **Allow with review** shows you every result regardless of content.